Support for the memory tool, Claude's means of saving information to files for later conversations, comes down to three values: the API is the Messages API, the status is Available, and the models are all models. Those values are shared by the Claude API, Amazon Bedrock, Amazon Bedrock (bedrock-runtime), Claude Platform on AWS, both Claude Models on Google Cloud offerings and Microsoft Foundry. None of these platforms has different support terms for the tool.